**Ground truth and the model's context**

Ground truth in an eval of a Claude-powered app means reference answers, rubrics and expected outputs, and it belongs in the grader only. None of it may be reachable from the context of the model under test: not through the system prompt, a tool result it can read, a file its code-execution or bash tool can open, or a fixture its container mounts. The separation has to be structural. A prompt that says "don't look at the answers" is not a defense.